**Q: I was about to write my own loop in Go to continue Claude turns that end early. Is there anything built in?**

There is. The Anthropic Go SDK (anthropic-sdk-go) added two client helpers in version 2.27.0 (2026-12-22), `betaresumption.WithResumes` and `ResumeIf`, which continue a turn that stops early. That release also made threads and tool runners resume stopped turns, so programs built on either of those are covered as well.

The helpers arrived alongside the API's resumption support, which is a beta. Resumption continues a response that stopped at a limit, and it is used by sending the `resumption-2026-10-08` beta and enabling `resumption`. Upgrade to 2.27.0 or later before looking for these names.